**Memories handled like any other file in the sandbox**

To look up or update a memory, an agent in a self-hosted Claude Managed Agents session calls the same tools it uses for other files: `grep` and `glob` to search, `read` to open, `write` and `edit` to change. A store meant for reference only can be attached with `access: "read_only"`. The SDK worker (`EnvironmentWorker` in Python, TypeScript or Go) makes both arrangements work. It lists the store directories under `/mnt/memory/` in the file tools' `allowed_roots` and places the read-only ones in `read_only_roots`.